Farmers using a grain co-op's assistant first asked only for current crop prices, which Claude looked up with `web_search_20260318` and `web_fetch_20260318`. Now they want to upload harvest records and get a chart of yield by field. Does the tool list have to change?

It does, because analyzing files and drawing charts is code execution for the application's own purposes. Until now the Claude API request needed no `code_execution` entry. Dynamic filtering, in which Claude 4.6 and later models write and run code to filter search results, is built into web tools dated `_20260209` or later and activates without that declaration. For data analysis, file processing or visualization, the developer adds the tool next to the web tools:

```json
{ "type": "code_execution_20260120", "name": "code_execution" }
```

The version must be `code_execution_20260120` or later, since the API rejects older versions alongside these web tools.